# How to split Code Review instructions across several files

Code Review, the Claude Code feature that reviews pull requests, takes review-only instructions from `REVIEW.md` at the repository root. When that file grows long, or when your review rules already live in another file, you can pull other files into it.

1. **Save each rule file at the repository root**, next to `REVIEW.md`. A path into a subdirectory, such as `@docs/review-rules.md`, isn't included. Skill files are the one exception.

```text
your-repo/
├── REVIEW.md
├── review-security.md
└── review-api.md
```

2. **Add one line per file** to the root `REVIEW.md`, holding only `@` and the file name.

```markdown
# Review instructions

Report at most five Nits per review.

@review-security.md
@review-api.md
```

Code Review swaps each `@` line for the contents of the named file, and those contents then apply as part of `REVIEW.md`.

3. **Protect the branch that `REVIEW.md` is read from.** The swap happens only when the review reads `REVIEW.md` from a protected branch. On an unprotected default branch, `@review-security.md` remains ordinary text. If the pull request under review changes `review-security.md`, that line is left out.

4. **Merge the rule files into that same branch.** A review reads `REVIEW.md` and its included files from one commit and never from the pull request's own changes. A pull request that adds `review-api.md` therefore isn't reviewed under the rules in that file, so merge it before expecting reviews to apply it.